A QA engineer looking over her list of running coding tasks sees a result that puzzles her. The most recent message alone doesn't explain how the agent got there, and she wants to read the conversation from the beginning. In agent view, the screen in Claude Code that lists all of a user's sessions, the key for this is enter. Pressing enter attaches her directly to the session, where she can explore the full transcript. That goes further than selecting a session, which gives a peek at the last turn. Anthropic described both actions when it introduced agent view on May 11, 2026. She opens the view with `claude agents`, picks the puzzling session, and presses enter.